**My Claude request uses web search and a JSON schema. It went through without an error, but where did the citations go?**

That result is expected. When you use web search together with JSON outputs (a schema sent in `output_config.format`), the Claude API accepts the request and returns JSON, but that JSON carries no citations.

Explicitly enabling the citations feature behaves differently: pairing it with `output_config.format` gets a 400 error. Web search produces no such error, so a successful response doesn't mean that citations came back.

Since web search is a server tool, take the JSON from the last `text` block. Earlier blocks can contain JSON or text that Claude wrote around the search. The Python and TypeScript parse helpers read the first `text` block, so use `client.messages.create()` for these requests.